Calling a TRES Finance rollup rule ineffective takes two findings, not one: the rule must match roughly nothing at present and must also have produced roughly nothing so far. The second finding comes from counting the aggregated entries the rule created, using the rule's id as `typeId` alongside the two rollup types:

```
subTransaction(type_In: ["rollup","rollup_fee"], typeId: "<rule_id>")
```

Claude applies this test when following tres-rollup-rules, the rule discovery skill in the TRES Finance plugin for Claude Code.